An office administrator has approved so many supply purchases through her agent that she would like to stop being asked about payments altogether.

Claude Duet, Anthropic's agent that acts on a user's behalf, has "don't ask me again" rules, but some steps aren't covered by them no matter how often the user has approved those steps before. Anthropic's examples are paying or sending money, deleting an order, and creating an account. The administrator's history of approvals therefore doesn't exempt her payments from review.

These steps are distinct from the actions that stay off-limits even with approval, such as trading securities. Paying for supplies can go ahead with her approval; a standing "don't ask me again" rule just doesn't cover it.